**ID prefixes in the Claude Tag API**

Each object in the Claude Tag API (beta, Claude Enterprise only) has a prefixed ID:

| Prefix | Object |
|---|---|
| `slch_` | Slack channel |
| `slws_` | Slack workspace |
| `capp_` | Bundle, a named set of access such as connectors and repositories |
| `btgt_` | Bundle target, one attachment to a channel or workspace |

Slack's own identifiers are separate and sit in the `slack` object, for example `workspace_id` `T01ABCD2EFG` and `channel_id` `C05HJKL6MNP`.